Omar, a database administrator at a logistics company, is reviewing a schema for tracking bulk Claude jobs. A colleague saw one identifier, `msgbatch_013Zva2CMHLNnXjNJJKqJ2EF`, counted its characters, and proposed a fixed-width column plus a validation rule that checks the prefix and length.

That design is fragile. The value is the `id` field of the `BetaMessageBatch` object returned by the beta Create a Message Batch endpoint on Claude Platform (`POST /v1/messages/batches`). The `id` is a string that uniquely identifies the batch, and the format and length of these IDs may change over time. Omar should store it as an opaque, variable-length string and drop the pattern check. It differs from `custom_id`, which developers choose for each request inside the batch and which does have a fixed rule: 1 to 64 characters matching `^[a-zA-Z0-9_-]{1,64}$`.